**Our tenant approved Claude's Microsoft 365 connector ages ago and search works fine. Why can't Claude send Teams messages or email for anyone?**

An older consent may not cover those actions. Sending email and Teams messages relies on the connector's write tools, which need additional Microsoft Graph scopes. If your tenant consented before write tools launched, or before the Teams write tools did, they won't activate until a Microsoft Entra Global Administrator reviews and approves the updated permission set. That approval takes place in your tenant's Enterprise Applications consent flow.

Consent is one of two steps. Write tools also have to be enabled for your Claude organization: in Organization settings > Connectors, find "Microsoft 365" and choose a setting for each write tool.